**`toolRunner` with a computer toolset (Anthropic TypeScript SDK)**

`beta.messages.toolRunner()` accepts a computer toolset driver directly in `tools`. Here `MyDesktop` is your subclass of `BetaAbstractComputerToolset20260801`, `backend` is whatever reaches the desktop, and `confirm` is your function that is asked before each call runs. The runner never closes the desktop, so the `finally` block is your responsibility.

```ts
const desktop = new MyDesktop(backend, { confirm });
try {
  const runner = new Anthropic().beta.messages.toolRunner({
    model: 'claude-sonnet-5-6',
    max_tokens: 1024,
    tools: [desktop],
    messages: [{ role: 'user', content: 'Open the calculator and compute 17 * 23.' }],
  });
  for await (const message of runner) console.log(message);
} finally {
  await desktop.close();
}
```